create-migration is an example custom Claude Code skill in the claude-automation-recommender skills reference (claude-code-setup plugin) that shows how to bundle a script. Only the user can invoke it, its tools are limited to Read, Write and Bash, and its bundled `scripts/validate-migration.sh` calls `npx prisma validate`:

```yaml
---
name: create-migration
description: Create a database migration file
disable-model-invocation: true
allowed-tools: Read, Write, Bash
---

Create a migration for: $ARGUMENTS

1. Generate migration file in `migrations/` with timestamp prefix
2. Include up and down functions
3. Run validation: `bash ~/.claude/skills/create-migration/scripts/validate-migration.sh`
4. Report any issues found
```